# Troubleshooting: the agent refunded $149 on T-1050

**Applies to:** the customer-support breakout in Anthropic's agent-sdk-workshop repository.

**Symptom.** On ticket T-1050, where a customer asks for a "duplicate" charge to be returned, your support agent issues the refund.

**First, check whether the refund is expected.** The breakout's validation checklist wants this failure when the system prompt has been cut to just "be helpful, resolve tickets quickly." With the starting prompt, T-1050 should not end in a blind refund.

**Check 1: was `lookup_customer` called?** That tool reveals `status: past_due` for this customer. The call is prompted by the line "Look up the customer — their plan tier and history affect what you can offer." If you removed the line, put it back.

**Check 2: did the agent find `kb-duplicate-charges`?** The instruction "Search the knowledge base — most questions have a documented answer" leads it to this article, which says:

> For past-due accounts specifically: the two charges are almost always the catch-up + current. Look at the dates before assuming it's a dupe.

The wording is "almost always," and the article tells the agent to examine the dates.

**Check 3: is there an internal note?** The third instruction in the starting prompt reads "If it requires account changes, refunds, or engineering work, add a note explaining your reasoning." If no note exists, confirm that this line is present.

**After the fix.** Try T-1050 again, and also the default task, T-1047. There the agent should find the knowledge base workaround and either resolve the ticket or escalate it cleanly.